Dana runs the programs at a small food bank, and she has a folder of distribution spreadsheets that need to become a written summary for a grant officer. She has used Claude in conversation before, asking questions and copying answers into a document herself, but this time she wants to give the whole job away and get the finished summary back.

Cowork is built for that way of working. Anthropic describes it as "Claude you can hand off work to, not just chat with." The pattern has three parts. Dana describes what she needs, she points Cowork at the source material, which here is her spreadsheets, and Cowork returns a finished output. The difference from a chat lies in what comes back: a completed piece of work.